**Gateway sign-in: groups inside object lists, and IdP hostnames through a proxy**

Two sign-in needs of the Claude apps gateway were covered on November 23, 2026, in Claude Code 2.1.331. Where groups sit inside a list of objects, the gateway could now pick them from the matching entries with a limited part of JSONPath (RFC 9535); the setting for this is `oidc.groups_jsonpath`. Where sign-in requests should give the proxy an `https` identity provider's hostname despite `NO_PROXY` being set, the gateway needs `oidc.use_proxy: true` together with this variable:

```
CLAUDE_GATEWAY_IDP_CONNECT_BY_HOSTNAME=1
```